**Controlling what a compaction summary retains**

An insurance-claims agent on the Claude API might need its summarized history to preserve each claim ID and decision. Server-side compaction (beta), which condenses older turns after a token threshold is passed, lets you direct the summary toward such details. Write that guidance as a complete prompt, because the default summarization prompt is swapped out for it rather than extended by it. The setting is the `instructions` string accepted by the `compact_20260112` edit.